**One check in my summarization eval keeps failing. Does that mean Claude's summaries are bad?**

Not necessarily, because the check itself may be at fault. The Claude Cookbook guide "Summarization with Claude" (August 7, 2024) recommends studying your results from Promptfoo, the open source LLM evaluation toolkit it uses, to find strengths and weaknesses, and revising the eval when it gives an inaccurate picture of performance.

The guide ran into this itself. Its `contains` eval failed a lot, and the probable cause was that some documents did not include the information the XML tags required. The conclusion was that this eval should be refined before it could assess performance accurately. When a test fails repeatedly, see whether your input documents can satisfy it at all.